At a furniture-rental startup, the habit is to mint a new admin key for every small automation and forget about it. The company also has deployments on AWS and Google Cloud. Now that it can fetch and answer cases from Anthropic programmatically, the platform engineer wonders how widely that ability spreads.

Access to the Safety Cases API, a beta part of the Compliance API, is broad on all three platforms:

- **Claude Platform:** Every Console Admin API key created while the API is available to the organization gets access. Limit who can create and hold these keys, and delete any that you don't need.
- **Claude Platform on AWS:** The IAM actions for Safety Cases cover every workspace, so limit who gets them.
- **Claude Models on Google Cloud (Anthropic managed):** The IAM permissions for Safety Cases also cover every workspace and need the same restraint.

Her first task is deleting the forgotten keys.